**Seeing which permissions an RBAC role has, in Rust**

*New to the Anthropic Rust SDK here. I know the ID of one of our organization's roles. How do I find out what that role is allowed to do?*

Use the `permissions()` resource nested under RBAC (role-based access control) roles. The call is `client.organization().rbac_roles().permissions().list(PermissionListParams)`. It sends `GET /v1/organizations/rbac_roles/{rbac_role_id}/permissions`, where `{rbac_role_id}` in the path identifies the role you are asking about. Awaiting the call returns `Page<RbacRolePermission>`, a page of that role's permission entries. Take care not to confuse it with `client.organization().rbac_roles().list(RbacRoleListParams)`, which lists the roles themselves and returns `Page<RbacRole>`.